Keeping pace with a platform used at some 2,500 pantries, soup kitchens, shelters and food banks takes a sizable technical staff. Anthropic's case study describes one such group as among the largest software and data teams in the charitable food system, and names the tools it builds with as Claude Design, Claude Tag, the Claude Developer Platform and Claude Code. The team belongs to Mid-Ohio Food Collective, maker of FreshTrak.